`docker compose logs` is the command that checks the stack in the MCP tunnels quickstart for Claude Platform, where MCP tunnels (connections from Claude to private MCP servers) are in research preview. It is run twice after `docker compose up -d` has started the containers. The `mcp-proxy` logs are filtered for `route configured`, and the `cloudflared` logs for `Registered tunnel connection`. On macOS and Linux the filter is `grep`; Windows PowerShell uses `Select-String` in its place.

```bash
docker compose up -d
docker compose logs mcp-proxy | grep "route configured"
docker compose logs cloudflared | grep "Registered tunnel connection"
```